**The Enterprise Admin Console and `mail.delete`**

The Enterprise Admin Console lets an administrator turn features off, and doing so for any feature makes the console's list replace the `disabled_features` list in the Claude for Outlook manifest. `mail.delete`, the entry that stops Claude from deleting mail, cannot be set in the console. As a result, Claude can then delete mail for members who sign in to the organization, even though the manifest disables deleting.